Someone who has just installed the Claude Code extension and wants to be shown around without leaving VS Code can take a built-in guided tour. On Windows or Linux, press `Ctrl+Shift+P` to bring up the Command Palette; on a Mac, the shortcut is `Cmd+Shift+P`. The command to run from there is named **Claude Code: Open Walkthrough**.